During testing of a university's Android app, a QA engineer named Wei taps links in the embedded Zoom virtual agent chat and asks where the app should decide which ones stay inside the app, which go to the phone's browser, and what to do with links meant for a new window. The Zoom plugin in Anthropic's knowledge-work-plugins repository addresses this under URL governance in its Android virtual-agent guidance, with two recommendations.

For the choice between opening a link in-app and opening it in the system browser, the guidance says to use `shouldOverrideUrlLoading` to apply the policy. For links marked `target="_blank"`, it says to use multi-window callbacks. The two cases are assigned to different mechanisms, so Wei can test them separately: ordinary links against the in-app versus browser policy, and `target="_blank"` links against the multi-window handling.